For work with Claude that involves card provisioning, beneficiary creation, or cashflow management, the Claude plugin marketplace lists a plugin with skills for each of those tasks. The same plugin also has skills for invoicing, billing, and payments. Its listing calls it an Airwallex CLI plugin for Claude, where CLI stands for command-line interface. The plugin is made by Airwallex and appears in the marketplace under the name Airwallex.